**Q: I've built three separate agents in Claude Managed Agents. How do I make a fourth one that's in charge of them? Python.**

Create the fourth agent like any other, but add a `multiagent` field with `"type": "coordinator"` and an `"agents"` roster. The roster lists the IDs returned when you created the specialists, so those have to exist first. This config is part of the Managed Agents beta.

```python
coordinator = client.beta.agents.create(
    name="Proposal Writer",
    model=MODEL,
    system="You assemble tailored sales proposals. ...",
    tools=[{"type": "agent_toolset_20260401"}],
    multiagent={
        "type": "coordinator",
        "agents": [
            prospect_researcher,
            case_study_picker,
            pricing_modeler,
            {"type": "advisor", "model": ADVISOR_MODEL},
        ],
    },
    betas=["managed-agents-2026-04-01"],
)
```

Here the three bare variables hold agent IDs, and `MODEL` and `ADVISOR_MODEL` hold model names such as `"claude-opus-5"`. The last roster entry isn't an agent. It names a model the coordinator can consult for advice mid-turn.